**Q: A plugin's skills and commands have an `allowed-tools` field. As the Claude Code admin, can I make that field have no effect while people keep using the plugin?**

That's what the `allowManagedPermissionRulesOnly` managed setting does for plugins. With it, Claude Code ignores the `allowed-tools` field in a plugin's skills and commands, apart from those that come from exempt sources.

The plugin itself still loads, because this key doesn't stop a plugin from loading. If you later decide to block the plugin outright, set it to `false` in managed `enabledPlugins`, which blocks it at every scope and hides it, or restrict the source of its marketplace with `strictKnownMarketplaces` or `blockedMarketplaces`.